The `@path/to/import` syntax lets a Claude Code CLAUDE.md file import other files. Each imported file is expanded and loaded into context alongside the CLAUDE.md that references it. This CLAUDE.md pulls in a README, package.json and a workflow guide:

```text
See @README.md for project overview and @package.json for available npm commands for this project.

# Additional Instructions
- git workflow @docs/git-instructions.md
```